**Lab exercise: finding out why Claude misread a prompt (Claude API)**

*Setup.* An invoice tool asks Claude for totals "per quarter" and receives calendar quarters, although the company uses fiscal quarters. The request is meant to use adaptive thinking, the mode in which Claude skips thinking on requests it can answer directly.

*Step 1: establish whether any reasoning took place.* Search the response's `content` for `thinking` blocks and note the value of `usage.output_tokens_details.thinking_tokens`.

*Step 2: verify the model.* Query the Models API and read `capabilities.thinking.types`, which shows the thinking values that the model accepts. A model with extended thinking alone replies to an adaptive request with a 400 `invalid_request_error`:

```text
adaptive thinking is not supported on this model
```

Extended thinking is deprecated. The lasting fix is a model that has adaptive thinking, and extended thinking can serve on the current model until that move is made.

*Step 3: read the reasoning.* Repeat the same request, this time asking for a summary:

```json
"thinking": {"type": "adaptive", "display": "summarized"}
```

Many models default to `"omitted"`, which yields thinking blocks with a signature and no text, so the first response may have shown nothing. Go through the summary and mark the point where the interpretation of "quarter" diverged from the intent. On Claude Opus 5.6 and Claude Sonnet 5.6, a block can come back empty even with `"summarized"`.

*Step 4.* Reword the sentence of the prompt that the summary shows was misunderstood, and run the request again.